The initiating-coverage skill's report template, in Anthropic's anthropics/financial-services repository, specifies a chart type for each financial performance measure. Revenue Growth Trajectory is a line chart with milestone annotations and growth % labels. Gross Margin Evolution is a line chart annotated with drivers such as scale, pricing and mix. Operating Margin Progression is either a waterfall from gross margin to operating margin or a line chart of the EBITDA margin trend. Free Cash Flow Generation is a combo chart, with bars for FCF and a line for FCF margin %.